The first tool call in a Claude Managed Agents session is not held up by sandbox setup. Timing explains this: in the Managed Agents beta, each session references an environment, and creating the session is what triggers provisioning of that environment's sandbox. No user event is needed to begin it. In the Python SDK, the step that sets provisioning in motion is `client.beta.sessions.create`, ahead of any `client.beta.sessions.events.send` call.